Adaptive thinking, requested on the Claude API with `{"type": "adaptive"}` or by leaving `thinking` out, is the setting to use when one request combines JSON output with tools that you define. The reason lies in how Claude Haiku 5.5 behaves with thinking off: when the output is JSON, it can skip a tool call that it needs.

```json
"thinking": {"type": "adaptive"}
```